In beta on the Claude API, message threads let the server keep a conversation, so each request after the first includes the new messages and omits the earlier history. Threads are best-effort, and two time limits describe how long one lasts:

| Limit | Counted from | What to expect |
| --- | --- | --- |
| 5 minutes | The last response that the API stored | Plan for the thread to expire |
| No more than 1 hour | The thread's last use | The API deletes the thread |

Keep a separate copy of the conversation in the application.